Turning on live transcription in an app built on the Zoom Video SDK for Web takes two steps, according to the guide in the Zoom plugin for Claude (repository anthropics/knowledge-work-plugins). Once the session has been joined, the app asks its SDK `client` for a transcription client. It then awaits the start call inside a try/catch block that handles failure. The two methods are `getLiveTranscriptionClient()` and `startLiveTranscription()`.

```javascript
// Get transcription client after joining session
const transcriptionClient = client.getLiveTranscriptionClient();

try {
  await transcriptionClient.startLiveTranscription();
} catch (error) {
  console.error('Failed to start transcription:', error);
}
```